To escalate a conversation from Claude Haiku 5.5 without losing the reasoning so far, a developer has to pick a target that can use its replayed thinking blocks. The candidates are Claude Sonnet 5.5, Claude Sonnet 5.6, Claude Opus 5.5, Claude Opus 5.6, Claude Fable 5.2 and Claude Mythos 5.2, on any platform that offers both models. Every other target fails the Claude API's model check, the test of whether the model now reading a block reads blocks from the model that wrote it.